**Q: I read that Kai Zhou at Nuro uses Claude Code's auto mode for 100 percent of his coding. So he never switches it off?**

He does switch it off in one kind of case. Zhou, a staff software engineer at Nuro, told Anthropic in an August 7, 2026 article: "I use auto mode for 100 percent of my coding work. Most of the time, I open three or four sessions running auto mode in parallel and just check in when I need to." Auto mode lets a classifier screen each action in place of manual approval. His exception is work that touches other teams. When Claude Code reviews a Pull Request on his behalf, for instance, he switches back to interactive mode and reviews each one before it goes out.